Some environments can never run the postinstall step of Claude Code's npm package, so the `claude` placeholder is never replaced by the native binary. Claude Code can still start there, provided the platform package was downloaded and an additional Node process at every launch is acceptable. A missing download shows up as `Could not find native binary package`, and optional dependencies must be re-enabled before anything else. The script that finds and launches the downloaded package is `cli-wrapper.cjs`:

```bash
node node_modules/@anthropic-ai/claude-code/cli-wrapper.cjs
```